Developers who want an agent's bash commands, file operations and code to run on their own infrastructure can arrange that in Claude Managed Agents through the environment. The setting is the environment's `config.type`, and the value for this case is `"self_hosted"`. Choosing `"cloud"` instead has Anthropic's infrastructure run the container that serves as the session's workspace. No third value exists, so every environment is one or the other.